**Q: I curled my Zoom Team Chat demo backend and the channel list endpoint came back with a validation error. That's actually an acceptable result for a preflight probe, correct?**

Correct. The Team Chat preflight runbook in the partner-built Zoom plugin (anthropics/knowledge-work-plugins) expects `api/channel/list` to return either validation errors or data. The result it treats as a problem there is a generic 404. It sets expectations for its other two curl probes as well, which target endpoints under `/team-chat/`. The `api/config` response should show the required flags as configured. The `api/bot/token` response should be JSON, either a 200 or an actionable 4xx, and it should never be an HTML 404 page.